# Project Review: A Freshly Scaffolded Remote MCP Server

**Submission.** A developer used a coding agent to scaffold a remote Streamable HTTP server for the Model Context Protocol (MCP) and proposes announcing it to users immediately. The agent had the `mcp-server-dev` plugin, the reference set of MCP development skills from the `anthropics/claude-plugins-official` GitHub repository.

**Comment 1: skills used.** The plugin offers three composing agent skills, named `build-mcp-server`, `build-mcp-app` and `build-mcpb`. This server wraps a cloud API and returns plain text, so the entry skill `build-mcp-server` handled it with no handoff. That matches the use case.

**Comment 2: scaffold choice.** The project starts from the Cloudflare Workers scaffold. That is one of the options that the reference skill includes for remote Streamable HTTP servers. It also includes portable Express/FastMCP setups, should the team prefer one of those.

**Comment 3: not ready to ship.** Scaffolding is followed by a round of iteration on tool descriptions and error handling, and neither has been revised since generation. Please do that work first.

**Comment 4: testing.** Run the server through MCP Inspector, which tests tools, resources and prompts interactively.

**Comment 5: release steps.** After testing, wire the server into an MCP client. Clients connect through local or remote configuration. Publishing to the MCP Registry then makes the server discoverable.

**Verdict.** Changes requested: revise tool descriptions and error handling, test with MCP Inspector, connect a client, and publish.